`anthropic.BetaTool` is the element type of the `Tools` slice given to the Go SDK's session tool runner, the helper that executes allowed custom tool calls in Claude Managed Agents. Each value comes from `toolrunner.NewBetaToolFromJSONSchema` and must be named the same as the corresponding tool on the agent. In the options below, `runTests` is such a value.

```go
anthropic.SessionToolRunnerOptions{
    Tools: []anthropic.BetaTool{runTests}, // from toolrunner.NewBetaToolFromJSONSchema, named as on the agent
}
```